**Q: Cut-offs like 0.50 and 25 in Anthropic's Small Business plugin apply in my own currency with no exchange-rate conversion, right?**

Right. Skills in the plugin carry rounding and attention thresholds, such as "flag a difference over 0.50" or "expenses over 25 with no receipt." The plugin's currency and locale rule says the cut-offs `0.50`, `25` and `200` are written as numbers in whatever currency the business invoices in, not as USD figures. For a business invoicing in AUD, the no-receipt line of `25` means AUD 25, and for one invoicing in GBP it means GBP 25. The rule calls these judgment lines rather than legal ones, which is why they need no converting.